The `retrieve`, `update` and `delete` methods of `client.beta.sessions.resources` act on a single resource of a beta Managed Agents session in the Anthropic TypeScript SDK. Their first argument is `resourceID`, not `sessionID`. All three use the path `/v1/sessions/{session_id}/resources/{resource_id}`: `retrieve` with GET, `update` with POST and `delete` with DELETE. The signatures show each return type.

```
client.beta.sessions.resources.retrieve(resourceID, { ...params }) -> ResourceRetrieveResponse
client.beta.sessions.resources.update(resourceID, { ...params }) -> ResourceUpdateResponse
client.beta.sessions.resources.delete(resourceID, { ...params }) -> BetaManagedAgentsDeleteSessionResource
```